**Q: In the 4D Framework for AI Fluency, aren't Delegation and Description both just "telling the AI what to do"?**

They are separate competencies. Delegation is deciding which work humans should do, which work AI should do, and how to distribute tasks between them. It involves understanding your goals and the AI's capabilities and making strategic choices about the collaboration. Description is communicating effectively with an AI system: defining outputs clearly, guiding the AI's process, and specifying the behaviors and interactions you want. Choosing to let Claude draft a report while you interpret the results is Delegation. Writing the prompt that explains what the report should contain is Description.